**Q: I sent `code_execution_20260521` to Claude Haiku 4.5 and the API took it without complaint. So programmatic tool calling works there, right?**

It doesn't, even though the request is valid. Claude Haiku 4.5 (`claude-haiku-4-5-20251001`) accepts both the `code_execution_20260120` and `code_execution_20260521` tool types on the Claude API. But programmatic tool calling, where code in the sandbox calls your request's other tools, isn't available on that model, and neither is the REPL state persistence that depends on it. On Haiku 4.5, both newer versions act like `code_execution_20250825`: Claude gets Bash commands and file operations. A successful request only shows that the tool type was accepted.